**Is the always-on thinking in Claude Sonnet 5.6 a default I can override, or a hard rule?**

It's a hard rule. Claude Sonnet 5.6 (`claude-sonnet-5-6`) accepts only adaptive thinking, the mode in which the model determines for itself when to think and how much. No request setting disables it.

Anthropic classes this as a breaking change for Messages API code, which means it can make a request fail or break the code that handles the response. Both sides deserve a check before you migrate. A request that turns thinking off returns a 400 `invalid_request_error`, and your response handling has to cope with thinking blocks. The valid choices are to send `thinking: {"type": "adaptive"}` or to omit the `thinking` field.